**Knowing who is speaking in Zoom RTMS audio**

Identifying the speaker in Zoom RTMS SDK audio can be done in two ways, according to the RTMS troubleshooting guide of the partner-built Zoom plugin. An app can request a stream per participant, the AUDIO_MULTI_STREAMS option:

```javascript
client.setAudioParams({
  dataOpt: 2  // Per-participant streams
});
```

Alternatively, it can listen with `client.onActiveSpeakerEvent((timestamp, userId, userName) => ...)`, whose callback receives the current speaker's ID and name. One of these is needed because AUDIO_MIXED_STREAM merges everyone's audio together, and in that mode the speaker's userId is missing from the metadata passed to `onAudioData`.